**Q: The credential definitely exists, and its `apc_` ID is well formed. Why would the Claude Tag API answer 404?**

Check the Bundle in the path. In the Claude Tag API (beta, Claude Enterprise organizations only), a valid credential ID returns `404` when the Bundle named in the path doesn't hold that credential. Domain entries (`apr_`) follow the same rule.

The status code tells you that the format passed, since an `id` that isn't a valid identifier of its kind returns `400` instead. Channels and workspaces have a similar split: a malformed ID gets `400`, and a valid channel or workspace ID gets `404` when it names none of your organization's channels or workspaces.